Developers tell Amara that commits Claude made before lunch were gone when they resumed their cloud sessions. She operates Claude Code self-hosted runners (public beta, Team and Enterprise plans), and a runner had released those idle sessions and deleted their workspaces.

Starting the runner with `--push-outcome-on-release` addresses this; the variable is `SELF_HOSTED_RUNNER_PUSH_OUTCOME_ON_RELEASE`, and the default is off. When the runner itself ends a session, as in a drain or an idle release, it pushes primary session branches that have new commits to `origin` before deleting the workspace.

The push is best-effort and adds 30 seconds to the shutdown budget. Resuming from those branches takes git 2.29 or later. Amara should restrict push access to `claude/*` refs. Repositories prepared by a `checkout` hook, a lifecycle script kept in `--hooks-dir`, aren't pushed, so she snapshots those from the `post-session` hook, which runs on every session end.